**Q: I'm scripting our whole Claude Enterprise plugin setup. I expected `POST /v1/organizations/plugin_marketplaces` to create a marketplace, like the matching call does for plugins. Am I missing it?**

You aren't missing it, because the Plugins API has no endpoint for that. Creating a plugin marketplace, connecting it to a repository, and deleting it are all done in claude.ai.

Your script can still cover the other marketplace tasks. It can find a marketplace's ID with `GET /v1/organizations/plugin_marketplaces`, look one up by ID, and set the default installation setting (who can use the plugins) for its plugins. It can also check content ahead of connection with the `validate_repository` and `validate_archive` endpoints under the same path.